**Three arguments for notes that outlast cleared results**

For Claude's saved notes to stand in for tool results that the Claude API has cleared, both features must be switched on in the same request. In Python that takes a tool entry, a beta name and an edit:

```python
client = anthropic.Anthropic()

response = client.beta.messages.create(
    model="claude-opus-5-6",
    max_tokens=4096,
    messages=[{"role": "user", "content": "Rename the helper in every file."}],
    tools=[{"type": "memory_20250818", "name": "memory"}],
    betas=["context-management-2025-06-27"],
    context_management={"edits": [{"type": "clear_tool_uses_20250919"}]},
)
```

The tool entry `memory_20250818` is the memory tool, and the edit `clear_tool_uses_20250919` is tool result clearing, part of the context editing beta. Claude Opus 5.6 and Claude Sonnet 5.6 receive no API warning ahead of clearing, which makes save timing something to test.